An event planner has been trading messages with her background assistant about one conference for weeks, and the conversation record has grown very long. The developer supporting her wonders how to shrink it without losing the venue decisions.

Anthropic's guide "Building always-on agents" gives two options when a session, the transcript of messages and tool calls, becomes too long. The developer can compact the older messages, which turns the older transcript into a summary, or start a new session, which begins with only the system prompt, tool definitions, memory files, and triggering events.

Both approaches lose detail. For that reason, anything that needs to persist should be saved to the agent's memory along the way. The venue decisions belong in a memory file as they are made, so they survive whichever option is chosen later.